Reviewing a setup script for a bike-share help desk bot, a developer notices a teammate passed the whole vault's ID as the place where Anthropic gets permission. The vault also stores keys for unrelated services.

When you create an Azure Key Vault key as a customer-managed encryption key (CMEK) for Claude, the final Azure CLI step assigns Anthropic's service principal the "Key Vault Crypto Service Encryption User" role on that one key, not on the vault. Look up the vault's ID, then append the key's path in `--scope`:

```bash
VAULT_ID=$(az keyvault show --name <your-vault-name> --query id -o tsv)

az role assignment create \
  --role "Key Vault Crypto Service Encryption User" \
  --assignee-object-id <sp-object-id> \
  --assignee-principal-type ServicePrincipal \
  --scope "${VAULT_ID}/keys/<your-key-name>"
```

Here `<sp-object-id>` is the `id` of Anthropic's service principal in your tenant. The role lets it read the key's metadata and wrap and unwrap other keys with it.